Sometimes the server behind Claude Code's Remote Control feature, which links a local session to a browser or the Claude mobile app, takes a request without rejecting it and then answers in a format that the running Claude Code version cannot interpret. This can occur as the remote session is being created or as its credentials are being fetched. Claude Code reports the situation with this message:

```text
Remote Control got an unexpected server response
```